During a long test run, a mobile developer types an urgent correction into her team's coding assistant. She used to hesitate before doing this, because an urgent message stopped the turn in progress.

The assistant is built on the Claude Agent SDK for TypeScript, where a person's message can carry priority `now`. Version 0.3.286 changed what such a message does: running shell commands, agents and MCP calls move to the background, and the message joins the running turn instead of stopping it. Her tests keep going.

Version 0.3.287 covered web calls. When a WebFetch or WebSearch call steps aside for a priority `now` message, its `tool_use_result` is:

```ts
{ detachedToolCall: true }
```

The real result follows in a later turn, so the team's interface should show that call as still pending.